A person who has numbers and would rather see them drawn as a graph can find a plugin for that purpose in the Claude marketplace on claude.com. Pagespool made it, and its stated function is converting a user's figures into graphs such as line graphs and bar charts. The marketplace lists the plugin under the name Graph Maker.